**On Microsoft Foundry, which header carries my key when I fetch a Claude skill version? I assumed `Authorization: Bearer`.**

The Microsoft Foundry form of the Get Skill Version request puts the key in an `api-key` header:

```bash
curl https://$ANTHROPIC_FOUNDRY_RESOURCE.services.ai.azure.com/anthropic/v1/skills/$SKILL_ID/versions/$VERSION \
    -H 'anthropic-version: 2026-10-21' \
    -H "api-key: $ANTHROPIC_FOUNDRY_API_KEY"
```

The bearer style you were expecting is what calls to `api.anthropic.com` and Google Cloud (Anthropic managed) use. The URL differs on Foundry too. Your resource, held in `ANTHROPIC_FOUNDRY_RESOURCE`, is the first part of the `services.ai.azure.com` hostname, and `/anthropic` comes before the endpoint path `/v1/skills/$SKILL_ID/versions/$VERSION`. Fill in the skill's identifier and the version to retrieve.